**`linked_billing_required` and the profile's `access_type`**

`403 linked_billing_required` can come from the user profile itself. The Claude API returns this code in Claude Platform linked billing (beta) to organizations that Anthropic has limited to billing customers, and its third cause is a profile whose `access_type` isn't `passthrough`. Update the profile with this field:

```json
"access_type": "passthrough"
```

The change can take about 10 minutes to take effect.